A developer on a small tools team has a handful of prompts and scripts that she wants to package for Claude Code, and she would like guidance on where each file belongs before she starts. The plugin-structure skill covers this ground. It is version 0.1.0 and belongs to the plugin-dev plugin in Anthropic's GitHub repository anthropics/claude-plugins-official. Its description says it should be used when a user asks to "create a plugin", "scaffold a plugin", "set up plugin.json", "use ${CLAUDE_PLUGIN_ROOT}", "add commands/agents/skills/hooks" or "configure auto-discovery". The description also covers requests for guidance on plugin directory layout, manifest configuration, file naming conventions and Claude Code plugin architecture best practices. Her request matches the listed phrase "scaffold a plugin", and the skill's file lives at `plugins/plugin-dev/skills/plugin-structure/SKILL.md` in that repository.